Midway through a large refactor, mobile developer Kwame wanted to see which steps Claude still planned to do, then hide the list again to free up screen space. He typed `/tasks` in Claude Code and got a view of background work instead.

The two views are different things. Claude's to-do checklist is shown and hidden by the `app:toggleTodos` action, bound to Ctrl+T by default. It belongs to the `Global` context, the set of keybindings that applies everywhere in Claude Code. Pressing Ctrl+T toggles the checklist's visibility, so one press reveals it and another hides it.

The `/tasks` command opens the background-task view, and `app:toggleTodos` is not a shortcut to it. If Kwame prefers another key for the checklist, he can map one to `app:toggleTodos` in a `Global` block of `~/.claude/keybindings.json`.